**Q: I've been told a Probe SDK preflight check is only worth adding if lots of users fail to join. We don't have that problem much, so can I skip it?**

Failed joins are only part of the case for it. The Zoom plugin's "Probe SDK Preflight Readiness Gate" use case, found in Anthropic's knowledge-work-plugins repository, lists three situations where running Zoom's Probe SDK before a join or start flow fits. One is wanting to reduce failed joins and also low-quality first-minute experiences. Another is needing a clear pass/warn/fail decision before launching the Meeting SDK or Video SDK user experience. The third is needing structured diagnostics for support workflows. If your users join successfully but have a rough first minute, or your support team lacks organized diagnostic data, the check still matches your situation.